Before a sales call, a user may want the full context from their customer relationship management (CRM) system. For a follow-up message, they may want a personalised draft that rests on the history of the deal. People who keep their sales records in HubSpot can do both from Claude, through the call prep and follow-up drafting workflows of the plugin named HubSpot Sales.